# Sample changelog entry: a Java service leaves Claude API version 2023-06-01

*The entry below shows what a complete migration release contains for a Java service that uses Anthropic's core SDK and its MCP artifact.*

### Changed

- Claude API requests now use version `2026-10-21` in place of `2023-06-01`.
- `com.anthropic:anthropic-java` is at 3.0.0, the first Java release on the new API version.
- `anthropic-java-mcp` is at 3.0.0 to match. The same pairing covers `anthropic-java-bedrock`, `anthropic-java-vertex`, `anthropic-java-aws`, `anthropic-java-foundry` and `anthropic-java-google-cloud`, none of which this service uses. Anyone who has one of them in a project moves it to 3.0.0 in the upgrade that raises the core artifact.

### Fixed

- API breaking changes were reviewed one by one, and those that affect this service were fixed. For example, Messages requests no longer send `temperature`, which returns a 400 error in `2026-10-21`.
- SDK changes, meaning the edits that version 3.0.0 itself requires, were made as a separate pass.

### Process

- The code was upgraded with the command below, which is the easiest route between these two API versions:

```text
/claude-api api-version
```

- The integration was tested against `2026-10-21` before release, and the dependency upgrade shipped in the same release as the fixes.

### Notes for neighboring teams

The number 3.0.0 applies to Java alone. TypeScript's `@anthropic-ai/sdk` and PHP's `anthropic-ai/sdk` reach `2026-10-21` at 1.0.0, and the C# `Anthropic` package reaches it at 13.0.0. Teams that call a model numbered 4.6 or lower on Amazon Bedrock hold their current SDK version until those calls move to a Claude 4.7 or later model.